**Our PHP and Ruby repos show no dependency diff in the Bedrock-to-Claude-Platform-on-AWS migration branch, while the others do. Did somebody forget them?**

Probably not. For those two languages the SDK package has one name on Amazon Bedrock and on Claude Platform on AWS: `anthropic-ai/sdk` for PHP and `anthropic` for Ruby. The packages below do change, so check that these repos were updated:

| Language | Amazon Bedrock | Claude Platform on AWS |
| --- | --- | --- |
| Python | `anthropic[bedrock]` | `anthropic[aws]` |
| TypeScript | `@anthropic-ai/bedrock-sdk` | `@anthropic-ai/aws-sdk` |
| C# | `Anthropic.Bedrock` | `Anthropic.Aws` |
| Java | `com.anthropic:anthropic-java-bedrock` | `com.anthropic:anthropic-java-aws` |
| Rust | `anthropic --features bedrock` | `anthropic --features aws` |

Go changes too, moving to `github.com/anthropics/anthropic-sdk-go/v2/aws`. An unchanged package name only means the dependency stays; the PHP and Ruby code still has to pick up migration changes such as the new model IDs.